# Pre-mortem: four regrets to prevent before turning on Enterprise Frontier Safeguards

In a pre-mortem, a team imagines that a project went wrong and works back to the cause. These are four imagined regrets about Enterprise Frontier Safeguards (EFS), a beta feature of Claude Platform.

**"We attached a customer-managed key to try it out."** Attaching the key is permanent. It also turns off some features and can switch on Access Transparency, which records Anthropic personnel access to covered data, for good. Of the three choices (access, key and customer-owned storage), the key is the only one that you can skip.

**"We disconnected the bucket and lost EFS."** Customer-owned storage can be undone only in part. Changing the bucket is possible, and so is no longer using it, but stopping takes the workspace off EFS. Using the storage can also leave Access Transparency permanently on.

**"We assumed we could back out ourselves."** An organization can't remove its own EFS access; that takes the Anthropic account team. A related commitment is the no-PHI record, which Anthropic keeps when you confirm in the Verification Portal that an organization doesn't process protected health information, usually while creating or linking the organization. It prevents HIPAA readiness there, and only Anthropic support can remove it. Removal can end EFS access and make the organization's API requests fail.

**"We wanted EFS for one application and covered three."** In a workspace with EFS on, every request to every model is covered. Traffic is divided by giving it separate workspaces, and the Default Workspace is excluded because it can't use EFS.